A field-service company lets technicians join troubleshooting calls from their phones through a web page. The product manager is drafting the phone experience and has sketched buttons for showing the phone's screen, blurring the job site behind the technician, drawing on a shared board, keeping the display on, and steering a colleague's computer.

None of those five buttons would work in a mobile browser. The Zoom plugin for Claude, in its browser-support reference for the Zoom Meeting SDK for Web, says that iOS and Android browsers have no screen share sending, no virtual backgrounds, no whiteboard editing, no Stay Awake feature and no remote control. The same reference marks receiving a screen share and viewing a whiteboard as supported on both platforms, so technicians can still watch what others present. It also recommends fallback messaging for features a browser lacks.